Say you gave Claude Code a carefully worded request earlier and want to find it again without retyping it from memory. Searching backward through your prompt history will locate it, and the shortcut that begins this reverse search is Ctrl + R. Scrolling with the up and down arrows is the other way to move through past prompts. Your terminal or IDE may use slightly different keys, which the `?` shortcut will show you.